# Five mistaken assumptions about agent harnesses for Claude Sonnet 5.5

A harness is the code that runs the tool loop and assembles requests to the Claude API. Each belief below leads to a bug or a missed improvement.

**"Progress summaries always require `display`."** Under `thinking: {"type": "between_tools"}`, the setting with no up-front thinking, the progress-update `thinking` blocks that carry the model's longer notes already include summaries. The client renders those that have text. Sending `display`, or any `thinking` field other than `type`, returns a 400 error in that mode.

**"Asking for an update distracts the model from its task."** With Claude Sonnet 5.5 at `high` effort and a tool for messaging the user, a harness reminder to report in produces updates more often and cuts the longest silences. Task quality shows no measurable change.

**"A one-turn reminder should be deleted once it has done its job."** Each reminder stays in the conversation history on later requests. Keeping it there leaves both the prompt cache and preserved thinking intact.

**"A token countdown after each tool result is harmless."** Claude Sonnet 5.5 can misread genuine messages as prompt injection when text arrives right after tool results. In interactive sessions where users type mid-turn, the harness shouldn't add its own token or budget countdown. Task budgets (beta) show a similar countdown and haven't been seen to cause the misread, though a session without one is worth trying if the problem appears.

**"'Minimize tool calls' is a safe default instruction."** On chat and knowledge-work tasks, Claude Sonnet 5.5 sometimes answers from training knowledge although a web search would catch changed rules, requirements, or charges. Removing such phrases, including "only use tools when strictly necessary," is the first fix, especially for support and research products.